**History-based autocomplete in bash mode (`!`)**

History-based autocomplete is a feature of Claude Code's bash mode, the mode marked by `!`, and was added in version 2.1.14. The user types part of a command and presses Tab. Claude Code then completes the command, drawing on that user's bash command history.